**Just clicked Create on a Claude Code scheduled task and nothing's running. Do I have to wait until tonight to test it?**

No waiting is needed. Clicking **Create** closes the dialog and opens the new task's detail page, and from then on the cloud scheduled task runs the next time one of its triggers matches. That could be the scheduled time, a matching GitHub event, or a call to its API endpoint. To start a run immediately, click **Run now** on the detail page. The run counts against your claude.ai account's usage and limits. Cloud scheduled tasks in Claude Code, previously called routines, are in research preview.